`SyncHookJSONOutput` describes a synchronous hook response in the TypeScript Agent SDK, and none of its top-level fields is required. `continue` and `suppressOutput` are booleans. `stopReason`, `systemMessage`, `terminalSequence` and `reason` are strings. `decision` is `"approve"` or `"block"`. The last field, `hookSpecificOutput`, is a union: its required `hookEventName` names the hook event, and that name determines which other fields the object may contain.

```typescript
const output: SyncHookJSONOutput = {
  decision: "block",
  reason: "...",
  hookSpecificOutput: { hookEventName: "Stop", additionalContext: "..." },
};
```